A reporting developer requested seven days of daily Claude for Government usage and received five rows. He wonders whether the other two were lost and how his chart should show them.

Gaps are normal in the Analytics API (beta). Each row in the `data` array covers one period and one combination of the fields in `group_by[]`, and a day, hour, member, product, or model with no usage has no row at all.

The response field `data_refreshed_at`, the time the figures run up to, tells him how to treat a gap. A missing row counts as zero if its period ends at or before that time. With `"data_refreshed_at": "2026-11-07T04:00:00Z"`, a missing November 6 row, whose period ends at `2026-11-07T00:00:00Z`, is a zero. A missing November 7 row ends later than that time, so the rule doesn't cover it yet.